**Why does the Claude API say `block_binding: Extra inputs are not permitted`?**

*The previous error on Claude Fable 5.2 told me to set `prefix_mismatch_behavior`. I did exactly that, and now the field is rejected. Was the advice wrong?*

The advice was right, but your request lacks the beta header. `thinking.block_binding` controls how the API treats thinking blocks that fail the history-editing check, meaning blocks produced before the system prompt, tools or an earlier message changed. The field belongs to the beta `thinking-binding-controls-2026-08-01`. Sent without that header, it produces a 400 whose message ends in `block_binding: Extra inputs are not permitted`. Add the header and resend:

```
anthropic-beta: thinking-binding-controls-2026-08-01
```

The beta is offered on the Claude API, Claude Platform on AWS, Bedrock and Vertex, and is unconfirmed on Foundry.